The seo-ai-visibility audit checklist in Anthropic's Small Business plugin attaches an impact and effort rating to each of its eight usual fixes. Three are high impact and small effort: unblocking crawlers, correcting wrong or contradictory facts, and adding schema.org structured data. Two are medium impact and small effort: publishing llms.txt and fixing titles and meta descriptions. Claiming and completing business listings is high impact with medium effort, rewriting thin content is high impact with large effort, and fixing JavaScript-only content is high impact with effort that varies.